Dispatchers at a regional ambulance supplier had been asking Claude about stock levels for months. An engineer reran the installer to fix an unrelated problem, and an admin then noticed an extra entry in the tunnel's certificate list that had not been there before.

For an MCP tunnel in Claude Enterprise, that combination has one reading. When the install worked before and an Owner (Owner or Primary Owner) finds that setup added a new certificate authority (CA) under **Certificates**, the CA that the install had stored was lost. Setup keeps a CA that it finds, which is why the `mcp-tunnel` Secret on Helm and `data/` on Docker Compose should be kept.

The repair is to switch the install to the CA that setup added. The Owner reaches the list from **Organization settings > Tunnels** in claude.ai. On a research preview tunnel, the procedure applies only on release 3.0.0 or later.